Does a museum's collections team have to learn a new schema language? Their developer wonders this while planning a tool where Claude reads old catalog cards and returns artifact records. She already knows JSON Schema from validating the museum's own API.

That knowledge carries over. Structured outputs on the Claude API, which make Claude's response follow a given schema, support standard JSON Schema. The schema is sent in `output_config.format`, and the JSON returns in the response's text content block.

Support comes with two boundaries. Anthropic documents a set of JSON Schema limitations and a set of complexity limits, and a schema has to fit within both. An artifact schema written for another validator should be compared against those lists before use. Some values, such as string lengths, aren't enforced by the API and need a check in the tool's code.